`Content-MD5` on a file content response from the Claude Compliance API is the MD5 digest of the bytes being served, base64-encoded as RFC 1864 specifies. Two other headers on that response for Claude Enterprise files are worth knowing. `Transfer-Encoding: chunked` is set every time. `Content-Type` gives the MIME type recorded for the stored content, which for a document stored as extracted text can still name the original document format.